After opting into a beta, a supplier vetting tool for a furniture importer started hitting 400 errors, but only on long research jobs and only on the request after a pause. The code still resends the paused message as it always did.

The beta is Resumable Messages, and it changes how a paused web search turn continues on the Messages API. Ordinarily, a response with `stop_reason: "pause_turn"` is continued by sending the assistant message back unchanged. When the request enables Resumable Messages, the continuation should use the paused response's resumption token. A continuation request that enables the beta and carries no token can return a 400 error.

The tool, which calls `claude-opus-5-6`, needs to keep the token from each paused response and supply it when continuing. One side effect matters for spend: with a resumption token, `max_uses` applies per request, so the whole turn can exceed it.